Reading through request logs, a developer at a furniture importer spots `Oak-Line` in the URL of her nightly Claude spending job. She wants that product line's numbers without its name sitting in the URL.

The name shows up because a project tag filter in the Usage and Cost Analytics API puts its keys and values in the URL. The way around it is to group by the tag rather than filter on it:

```
group_by[]=tags.claude_project[product_line]
```

The report returns one row for each value of the tag, and her code uses the rows for `Oak-Line`.

Two conditions come with the switch. The key, `product_line`, still goes in the URL. The request also becomes subject to the limits on grouping by project tag, such as a longest range of 31 days, and breaking a limit returns a `400` error. Project tag reporting is in beta under the header `analytics-usage-cost-2026-08-24`.